**Q: Adding a dependency to anthropic-sdk-rust: just edit `Cargo.toml` and commit?**

That is not quite enough, and sometimes it is the wrong place. The repository's CLAUDE.md says a dependency of generated code is changed in the generator. Other dependencies, along with features and examples, are added to `Cargo.toml`, with dependencies sorted by name. After that edit you run:

```
./scripts/lock
```

The crate's version lives in both `Cargo.toml` and `Cargo.lock`. Keep the compiler floor in mind as well: the oldest supported compiler is the `rust-version` in `Cargo.toml`, and CI builds with it.